**Model IDs and the Claude Models API**

Every Claude API request names a model, and the name has to be exact. An ID that a developer guesses, or assembles from a pattern seen in other model names, causes an API error when it turns out to be wrong. Where a model has an alias, such as `claude-opus-4-8` for Claude Opus 4.8, the alias is the preferred form to put in code.

The identifier is only part of what an application needs to know about a model. It may also need the context window, the ceiling on output tokens, and whether features such as thinking, vision, effort or structured outputs are supported. A static table of models records these values as they stood when the table was cached. The Models API returns them live, which makes it the better choice whenever current information matters.

In the Anthropic Python SDK, one call fetches a single model's metadata:

```python
m = client.models.retrieve("claude-opus-4-8")
m.id                 # "claude-opus-4-8"
m.display_name       # "Claude Opus 4.8"
m.max_input_tokens   # context window (int)
m.max_tokens         # max output tokens (int)
```

The returned object separates the machine identifier from the readable name. `id` holds the string used in requests, while `display_name` holds the friendly label. The two token limits have similar names and different meanings. `max_input_tokens` is the model's context window, and `max_tokens` is the largest number of output tokens the model can produce. Both are integers, so they can be compared with other numbers without parsing.